**Noma Security AI-DR for Claude Enterprise**

Noma Security offers an AI Detection and Response (AI-DR) integration with the Claude Compliance API, the Anthropic API that opens Claude activity to security and compliance platforms. It gives security teams continuous visibility into Claude Enterprise usage. Noma detects sensitive-data exposure, risky prompts, and policy violations, and it does so with full behavioral context, so that teams can approve Claude with governance in place.